**Claude sends Outlook mail from my friend's personal account but won't from my work account. Who turns that on?**

Your administrators do. In Claude's Microsoft 365 connector, changes such as sending mail or updating a file are called write actions. With a work or school account, administrators decide whether you have them, so if Claude can't take an action you need, ask an Owner of your Claude organization or your Microsoft administrator.

Your friend's case is different because a personal Microsoft account, which can be connected on Free, Pro, Max, and Ultra plans, gets write actions in Outlook and OneDrive once it's connected. Write actions are subject to per-user limits.